A platform engineer builds a chain of guidance documents in which one file points to the next. Inside `docs/style.md` she writes a reference as though it started from the folder where she launches her terminal, and the expected guidance is missing.

She is using imports in Claude Code's CLAUDE.md, the `@path` syntax that loads another file into context. A relative import path resolves from the file that contains the import, not from the working directory. To reach `docs/naming.md` from `docs/style.md`, she writes:

```text
@naming.md
```

Imported files may import further files recursively, with a maximum depth of four hops. If her chain of documents runs longer than four hops from the CLAUDE.md, she needs to flatten it so that every file falls within that limit.